**What are the exact names of the retrieval tools in the Meltwater plugin for Claude?**

Three tools on the Meltwater MCP server share the `unified_retrieval_` prefix, as shown in the plugin's Claude marketplace listing:

- `unified_retrieval_document_retrieval_tool`
- `unified_retrieval_query_gen_tool`
- `unified_retrieval_statistics_retrieval_tool`

Each of these names ends in `_tool`, unlike the server's other seven tools, which are `explore_plus_list_searches` and six `listening_` tools. The Meltwater MCP server links AI tools and workflows to Meltwater's media and social intelligence, and the listing makes an active Meltwater subscription a requirement for using it.